**Q: I'm new to testing Claude Code mods. How do I fake environment variables, stored data and time without hand-writing a hook for each?**

Use `mock` from the testing kit, `claude-code/testing`. It answers the world beneath the mod (the Claude Code plugin under test) from memory, one noun of the engine's `$` at a time. Each member is a plain function over the test's `on` that registers hooks where you call it:

- `mock.env(on, variables)` answers `$.env`.
- `mock.store(on, entries)` answers `$.store`.
- `mock.clock(on)` answers `$.clock`.

The mocked clock has `advance(ms)`, which resolves every wait the mod asked for as the clock crosses it. That covers waits made through `$.clock.sleep`, `after` and `every`.